# The Claude Code debug log as a record of mods

A mod extends Claude Code with a module of hooks, each of which handles an event. When a module or a hook fails, Claude Code skips it and the session continues, so a broken mod can resemble one that does nothing. The debug log, written when Claude Code starts with `--debug`, closes that gap. It holds a line for each module Claude Code loads or refuses, each hook that fails, and each result it refuses. For that reason it is the place to look when the transcript is silent.

## A load line

Successful loading is recorded with the mod's name and the events it handles:

```text
hooks module first-mod@inline loaded (worker, environment 2, tier user); events: session.start,tool.call,command.run,ui.render
```

The `@inline` after `first-mod` marks a mod loaded with `--plugin-dir`. The four names after `events:` are the events this mod handles.

## A refusal line

Some lines explain why a value had no effect. `settings.read: refused to the engine` reports that Claude Code's request for settings was refused. In that case Claude Code throws away what every `settings.read` hook returned, and the settings' own values remain in force.

## Lines the mod writes

A mod can add entries of its own with `$.ui.log`, and the second argument decides the destination:

```javascript
$.ui.log('message', { to: 'debug' })  // a line in the debug log
$.ui.log('message')                   // a dim line in the transcript
```

Omitting `{ to: 'debug' }` puts the message in the transcript and not in the log.